**Sending an image and text together to Claude on Amazon Bedrock**

A multimodal request combines several kinds of input in one message. To ask Claude on Amazon Bedrock about a picture, for instance, a user message can include a png image block carrying its source bytes and then the question "What's in this image?". Text, images and other media types can share a single message this way, which explains why the message's `content` field is a list, even though that structure may look overly complex at first.